**`domain_read_only`: status, triggers, and scope**

`domain_read_only` arrives with status `400` when the Claude Tag API is asked to update or delete a domain entry whose `read_only` field is `true`. A domain entry is an allow or block rule held by a Bundle. The error concerns writes only: the API can still read such an entry, for example with `GET /domains/{domain_id}`. Both `POST /domains/{domain_id}` and `DELETE /domains/{domain_id}` produce the same code for it. The Claude Tag API is in beta and is available to Claude Enterprise organizations only.